**If a project tag key shows as archived, did our projects lose that tag?**

*I saw an `archived` action in the Compliance API feed for our cost code key and panicked, since I thought archiving wipes the tag from every Claude project.*

Nothing was removed from your projects. In a `claude_project_tag_key_updated` activity, the action `archived` means that the tag key can no longer be given a new value on a project. Projects that already have a value for the key keep it.

Archiving can also be reversed. An activity of the same type with the action `unarchived` means that the archived key is active again. To follow one key through both events in `GET /v1/compliance/activities`, match on `claude_project_tag_key_id`.